**Runbook: recovering an interrupted Compliance API export job**

*Applies to:* a job that pages through Anthropic's Compliance API, including a backfill of the Activity Feed (`/v1/compliance/activities`). A backfill moves toward older activities by sending each response's `last_id` as `after_id`.

**1. Identify the failure.** A 5xx response, a timeout, or a network error leaves the job's position where it was. A cursor taken from a page that was returned successfully stays valid, so send the same request again with the same cursor.

**2. Resume from the stored cursor.** If the process died, restart from the persisted value. With no stored value, leave out `after_id` and start from the beginning.

```text
cursor = stored_cursor
loop:
  if cursor is not null:
    page = GET /v1/compliance/activities?after_id={cursor}&limit=100
  else:
    page = GET /v1/compliance/activities?limit=100
  store(page.data)
  if page.last_id is not null:
    cursor = page.last_id
  if not page.has_more: break
persist(cursor)
```

The loop advances only after storing a page, ends when `has_more` is `false`, and saves the final `last_id` once every page it covers is stored.

**3. Do not repair cursors by hand.** Cursors and page tokens are opaque strings with an unstable internal format, and code that parses them will break without notice. Return them unchanged, and never set `after_id` and `before_id` together.

**4. Check the clock if the job reads local sessions.** Page tokens on these endpoints are the exception after a long pause. A walk is one pass through the pages.

- On the local session messages endpoint, a walk's `page` tokens expire 24 hours after its first page. Resume inside that window, or restart without `page`.
- On the local session list, an old token still works but is re-evaluated against the current retention boundary, so sessions can be skipped. Finish list walks within 24 hours too.